**Q: If I paste an MCP server URL into Claude as a custom connector, it can only look things up, yes?**

It can do more than read. A remote Model Context Protocol (MCP) server that you add by URL gives Claude tools, and those tools can read data from applications, create, modify, or delete data, and take actions on your behalf. A custom connector also links Claude to an unverified service, so treat adding one as granting real access. Review tool approval requests carefully, and click **Always allow** only for trusted servers. If the server offers a tool you don't need, select the connector at claude.ai/customize/connectors/yours and set that tool's permission to **Blocked**.